**Keeping Zoom from retrying an RTMS webhook**

To stop Zoom from retrying a webhook while an app is still busy, the acknowledgement has to go out before the work starts. This handler gets the order wrong, since Zoom retries during the `await`:

```javascript
// WRONG
app.post('/webhook', async (req, res) => {
  await heavyProcessing(req.body);  // Zoom retries while waiting!
  res.status(200).send();
});
```

The corrected version calls `res.status(200).send()` as its first statement and then schedules the processing with `setImmediate(() => handleRTMSEvent(req.body))`. This respond-200-immediately rule for Zoom RTMS webhooks comes from the RTMS skill of the partner-built Zoom Plugin for Claude.